When a request to delete a Claude Tag session removes nothing, the session may still exist even though the status is `404`. The two things to verify are the session ID and whether the key covers the organization that the session belongs to. An uncertain outcome, where the session might not be deleted, arrives as `503`, and an `x-should-retry` header set to `true` is the signal to resend. Both come from the Compliance API's session delete endpoint, in beta for Enterprise plan organizations with the API enabled.